**Worked example: reviewing a hypothetical interceptor change in anthropic-sdk-java**

Suppose a pull request to the Anthropic SDK for Java adds a hand-written interceptor with retry logic. A reviewer applying the repository's REVIEW.md, which lists findings to report as Important, goes through the diff as follows.

*The retry path.* The interceptor receives an `HttpResponse` and retries without returning or closing it. That is Important: the rule covers clients, backends and interceptors, on any path that retries or throws.

*The body.* Elsewhere the code reads the response body and then returns it too. With no `buffered()` call first, this is a second finding. The same rule holds for a request body that is read and then sent.

*A field lookup.* The diff pulls a field by name through `asObject()`, although a generated accessor returns it. Reading from a `JsonValue` that way is Important, and using `_json()` or `JsonValue.from(model)` would be too.

*The baseline.* One of the `config/detekt/baseline-*.xml` files gains an entry for the new code, which is reported.

*Naming.* A new public name writes the initialism "ID" in full capitals. REVIEW.md wants initialisms written like words in PascalCase and camelCase, as in `UserId`, `ApiKey` and `AwsClient`, while a non-initialism product name such as `GitLab` keeps its capitals. The reviewer confirms that the name neither overrides nor implements an existing one and is not the same option on another client, then reports it.

*Comments.* A five-line comment on a non-public helper exceeds the three-line limit for symbols that are not public. A one-line comment that restates the code beneath it is flagged as well.